A contractor inherits a campsite-reservation bot, half Python and half JavaScript, whose repeated instructions never seem to be reused by Claude. Reading every file would take days, so a text search is the better first move.

Claude prompt caching matches the exact bytes of the prompt's prefix, and any change invalidates everything after it without raising an error. These search terms catch the values that differ on every request:

```bash
grep -rnE "datetime\.now\(\)|Date\.now\(\)|time\.time\(\)|uuid4\(\)|crypto\.randomUUID\(\)" src/
```

Request IDs deserve a search too, under whatever name the project gives them. Only matches that feed the prompt prefix matter. A clock call in the system prompt changes the prefix on each request, and a unique ID early in the content makes every request unique. Each offender can move after the last `cache_control` breakpoint, or be deleted if the prompt doesn't need it.